A finance operations head has no developers on her team and wonders where autonomous AI has been useful outside of software work. The 2026 State of AI Agents Report from Anthropic addresses this directly. In its late-2025 survey with Material of over 500 US technical leaders, the highest-impact use cases for AI agents beyond engineering included data analysis and report generation, at 60%, and internal process automation, at 48%. Looking ahead, 56% planned to implement agents for research and reporting over the next year. The first two figures describe impact as reported at survey time, while the third describes a plan. For her shortlist, data analysis and report generation is the higher-rated of the two use cases named, followed by internal process automation.